# Diagnosing refused sign-ins with `gatewayInternalNetworks` in Claude Code

`gatewayInternalNetworks` is the managed setting (Claude Code v2.1.268 or later) that lets `/login` accept a Claude apps gateway on a public IPv4 block that your organization owns. When sign-in is refused, work through these questions in order.

**Is the key where Claude Code reads it?** It counts only in the managed settings file, MDM profile or registry policy that carries the gateway login keys. User, project and server-managed settings have no effect on it.

**Is the value valid?** It must be a list of strings:

```json
{
  "gatewayInternalNetworks": ["203.0.113.0/24"]
}
```

Copying that block unchanged fails, because it is a documentation range, so replace it with yours. A broken rule or a wrong type makes Claude Code refuse new gateway sign-ins on the machine, and a wrongly typed value also shows up among the invalid managed settings that it reports. Trying a value on a single machine before deployment catches this early.

**Does the hostname resolve only inside one block?** An extra record outside the block is grounds for refusal, including a private or IPv6 one.

**Where does the machine connect from?** It has to be inside the gateway's block. Claude Code turns away a machine behind NAT, in a container or WSL2, or on a VPN whose address pool is outside the block, and it names the address that the machine connected from.

**Is a proxy in the path?** The connection must be direct. When `HTTPS_PROXY` covers the gateway host, `/login` refuses and states which `NO_PROXY` entry to add.

Success is visible in the trust prompt, which adds a line with the machine's address, the gateway's address and the block containing both.